A listed duration of 3-4 minutes and a single consolidated file, `waypoints/assessment.json`, mark the first stage of a payer's prior authorization review in Anthropic's anthropics/healthcare repository. That file is what Subskill 2, Decision & Notification, reads when it begins. The stage that writes it is Subskill 1, Intake & Assessment, of the Prior Authorization Review Skill (`prior-auth-review-skill`), a Claude Code skill for health insurance payer organizations.